Dee installs commercial signage. She bought a list of local businesses last year and got nowhere, because nothing on it told her who needed a sign this month.

The lead-finder skill in Anthropic's Small Business plugin addresses that gap with signal, which is 40% of a lead's score. Signal is evidence that something is happening at a company right now. The skill's scoring guide calls it "the difference between a prospect list and a directory."

Two triggers sit at the top of the 0 to 10 scale. A new location, an expansion or a major permit filed scores 10, because the company is spending and its existing vendors may not scale. Hiring for a role related to what the owner sells scores 9, because the budget is already approved. For Dee, a retailer that has filed a major permit for a new storefront earns the full 10 on signal.